The `rfq-to-quote` skill in Anthropic's Claude for Manufacturing plugin covers the case where a customer's answer flips the bid/no-bid recommendation. Claude is told to say so and explain why. The estimator's earlier yes at Gate 2 lapses, since it covered only the recommendation recorded in `bid_decision_basis`. The decision, and that of the changed line, goes back to `draft`; `bid_decision_reset` is set to what changed; and Gate 2 is asked again with the change named. No line is quoted on a yes given before it flipped.